A holding company has several subsidiaries, each a child organization on Claude Enterprise, and Ingrid wants one job to show which connectors each subsidiary's staff cannot ask for in claude.ai. The beta List Connector Request Blocks endpoint, `GET /v1/organizations/connector_request_blocks`, supports this through the `organization_id` query parameter. With a `read:compliance_org_data` or `read:org_audit` key created for all of the parent's linked organizations, she passes a child's UUID or `org_`-prefixed ID to read that child instead of the organization where the key was created. A value in neither format returns 400. An organization that is not a child of the key's parent, or where the Connectors API is unavailable, returns 404. `read:compliance_org_data` works only while the Compliance API is enabled, and calls need `anthropic-beta: ce-connectors-2026-09-16`.